# The Parallel Plugin for Claude: An Overview

Parallel is a plugin listed in the Claude marketplace at claude.com/marketplace/plugins/parallel. It covers three kinds of work on public pages: web search, web research and web scraping, which means pulling data out of web pages.

## Access

Searching the web and reading pages with Parallel require no account. Deep research with citations is different, because the user has to sign in for it. Two further features are limited to eligible users: searching flights, and using Shopping for price comparison.

## Suggested uses

The marketplace listing names several tasks that Parallel suits. A user can find sources for a fact check or for a competitor analysis. Parallel can act as a web scraper that extracts data from pricing pages. It can also fact-check code examples against API docs.

## Contents of the plugin

The listing shows six skills and one subagent as included. The skills are:

- `migrate-to-parallel`
- `parallel-api`
- `parallel-cli-setup`
- `parallel-data-enrichment`
- `parallel-decide`
- `parallel-deep-research`

The subagent is named `parallel-subagent`.

Taken together, a person who has just added Parallel to Claude can gather sources and read pages right away, signs in when the task calls for cited deep research, and gets flight search and Shopping only if eligible.